**The `virtual-agent/ios` skill**

`virtual-agent/ios` is a skill in the partner-built Zoom plugin, a Claude plugin for planning, building and debugging Zoom integrations that lives in Anthropic's knowledge-work-plugins GitHub repository. It covers integrating Zoom Virtual Agent into iOS apps via WKWebView. Its front matter describes its scope:

```yaml
name: virtual-agent/ios
description: "Zoom Virtual Agent iOS integration via WKWebView. Use for Swift/Objective-C script injection, message handlers, support_handoff relay, and URL routing policies."
```

Four kinds of work therefore fall to it: injecting scripts from Swift or Objective-C, message handlers, relaying `support_handoff`, and policies for routing URLs.